An observability engineer at a university is used to pasting full URLs ending in `/v1/logs` into exporters. She now has to tell Claude Desktop on third-party (3P) where to send its session activity, and she isn't sure how much of the URL to enter.

The key is `otlpEndpoint`, and it takes only the base address of the collector's receiver for the OpenTelemetry protocol over HTTP (OTLP/HTTP):

```json
{
  "otlpEndpoint": "https://otel-collector.example.com:4318"
}
```

Claude Desktop on 3P adds the request paths on its own: `/v1/logs`, `/v1/metrics`, and `/v1/traces` when traces are enabled. She should leave those suffixes off.

If her collector is served under a path, she can include that part. A prefix placed in front of the request paths, as in `https://observability.example.com/otlp`, is kept.